**Which Claude models work with Resumable Messages? We run a mix of Opus, Sonnet and Haiku.**

Resumable Messages, the beta Messages API feature enabled with the header `resumption-2026-10-08`, supports fourteen models:

- Fable: `claude-fable-5-2`, `claude-fable-5-1`, `claude-fable-5`
- Mythos: `claude-mythos-5-2`, `claude-mythos-5-1`, `claude-mythos-5`
- Opus: `claude-opus-5-6`, `claude-opus-5-5`, `claude-opus-5`, `claude-opus-4-8`
- Sonnet: `claude-sonnet-5-6`, `claude-sonnet-5-5`, `claude-sonnet-5`
- Haiku: `claude-haiku-5-5`

For your mix, check the exact version of each model. The only Haiku model on the list is `claude-haiku-5-5`, and `claude-opus-4-8` is the only entry from before the version 5 models. Sonnet support covers Sonnet 5, 5.5 and 5.6.